Typing a complete URL seems natural to the developer of a museum's exhibit-research agent, but the form never asks for one. When an MCP tunnel (research preview on Claude Platform, routing to private MCP servers) is selected on the MCP server card in the Claude Console's Create session dialog box, the address is assembled from parts.

**Subdomain** takes the subdomain that the proxy's `routes` map sends to the MCP server. **Path** takes the path that the server expects. The **Resolves to** line joins both with the tunnel domain. If the museum's staff wiki is routed as `wiki` and listens on `mcp`, the line reads:

```
https://wiki.abcd1234.tunnel.anthropic.com/mcp
```

Before continuing with the Claude Managed Agents session, the developer should check that this line shows the intended subdomain and path under the tunnel's own domain.